**Q: Wait, an `mcp_toolset` sits in the `tools` array but can have its own `tools` field? What's that for, and what other optional fields am I missing?**

The inner `tools` field is an optional array that holds a pinned copy of the MCP server's tool list. Pinning works only with the `mcp-client-2026-09-15` or `mcp-client-2026-11-21` beta header; `mcp-client-2025-11-20` doesn't support it. Send just one MCP beta header, and pick one your platform accepts.

The other field people overlook in Claude's beta MCP connector is `cache_control`, an optional object that configures a prompt caching breakpoint for the toolset. With `default_config` (set-wide settings) and `configs` (per-tool overrides), that makes four optional fields alongside the required `type` and `mcp_server_name`.